A department chair notices that the worksheets for students working below grade level carry heavy help on every question, from first to last. He wants to know how support should taper off.

Rule R7 in the social studies reference of Anthropic's `k12-lesson-differentiation` skill has Claude sequence each level's worksheet tasks with progressive cognitive demand. For the below-level tier it sets a fade pattern for embedded scaffolds, meaning supports printed directly on the task, such as an organizer, sentence support or annotation prompt:

| Task | Embedded scaffolds | Pattern |
|---|---|---|
| Task 1 | Up to 2 | Scaffolded |
| Task 2 | Up to 1 | Guided |
| Task 3+ | 0 embedded | Independent |
| Exit ticket | 0–1 | Mastery check |

The stated goal is "a true fade (2 → 1 → 0), not cosmetic variation across uniformly-dense tasks." Swapping one support for another while keeping every task equally dense would miss that goal.